Adaptive thinking is the default on Claude Opus 5+ and Claude Sonnet 5+: a Claude API request to these models that omits the `thinking` parameter entirely gets it. The explicit way to ask for the same setting is `thinking: {type: "adaptive"}`. This Python SDK request to Claude Opus 5.6 has no `thinking` argument, so it runs with adaptive thinking:

```python
with client.messages.stream(
    model="claude-opus-5-6",
    max_tokens=64000,
    messages=[{"role": "user", "content": "Estimate the paint needed for a room"}]
) as stream:
    for text in stream.text_stream:
        print(text, end="", flush=True)
```